**Our chat users shouldn't see an error because a discount didn't apply**

*We run a support bot on the Claude Messages API and retry refusals on a second model ourselves. Honestly I'd rather pay a bit more than fail the turn. Is there a switch for that?*

Yes, `best_effort` mode. Fallback credit (beta header `fallback-credit-2026-07-01`) normally takes the refusal's token as a string, and a failed token then produces a 400 error. Send an object in place of the string, and a failed token yields the answer at the normal price. In the Python SDK, with `token` taken from the refusal's `stop_details.fallback_credit_token`:

```python
response = client.beta.messages.create(
    model="claude-opus-4-8",
    max_tokens=1024,
    cache_control={"type": "ephemeral"},
    messages=messages,
    fallback_credit_token={"token": token, "mode": "best_effort"},
    betas=["fallback-credit-2026-07-01"],
)
```

The retry's `usage.fallback_credit` shows whether the credit was redeemed.